**New Enterprise owner here. Where do I manage the mode in which Cowork approves things by itself?**

You're describing "Automatically approve" mode, also called auto mode, in Claude Cowork. For Team and Enterprise organizations, its controls are in Organization settings > Capabilities, and there are two of them. The first, **Allow "Automatically approve" mode**, decides whether your members can use the mode at all. The second, **Start new tasks in "Automatically approve" mode**, decides whether new chats and tasks can begin in it. If you were searching under Organization settings > Cowork, where the main Cowork toggle lives, switch to the Capabilities page instead.